`BetaSessionNewParamsAgentUnion`, from the `anthropic` package of the Go SDK, names the agent behind a Claude Managed Agents session. Two of its fields do this job. `OfString` accepts the bare agent ID. `OfBetaManagedAgentsAgent` is the typed alternative, meant for cases where a specific agent version is required. Go SDK 2.16.0 and earlier spell that second field with a trailing `s`, as `OfBetaManagedAgentsAgents`.

```go
// ID only
Agent: anthropic.BetaSessionNewParamsAgentUnion{
    OfString: anthropic.String(agent.ID),
},
```